Priya does business development for a recruiting agency. She has a list of companies she wants as clients, but she does not know who makes the decisions there or how to reach them, and she dislikes paying for addresses that were never confirmed.

Two features of the Enrichley plugin for Claude handle these steps in order. People Search finds decision-makers at the target companies. Email Finder then finds and verifies their work emails, including on catch-all domains, which are domains set up to accept mail sent to any address. Enrichley's listing says Email Finder charges only for verified emails.

Priya asks for each step in plain language inside Claude. Before any paid search or enrichment run, she reviews the quantity and maximum credits and confirms. She then downloads the completed prospect list from Enrichley.